**Comparison: which features to teach at each level in Chat, Claude Code and Claude Cowork**

Anthropic's curriculum sorts each product's features into Basic, Middle and Lasting levels according to durability, or how long a feature keeps affecting your work with Claude.

| Level | Chat | Claude Code | Claude Cowork |
|---|---|---|---|
| Basic | Iteration, model selection, file uploads, web search | Prompt clarity, file references, model selection | The initial prompt, model selection, embedded questions, output review |
| Middle | Artifacts, thinking and effort, connectors | Skills, slash commands, MCPs | Connectors, plugins, skills |
| Lasting | Projects, custom instructions, memory | CLAUDE.md, hooks, subagents | Scheduled workflows, multi-step automations |

The teaching approach differs by product. A Chat trainer demonstrates the Basic features and lets people explore with their own tasks, pairs creation with format specification at Middle while framing higher effort as "when you want Claude to think harder", and at Lasting shows how a well-set-up Project changes every conversation in it.

With Claude Code, Basic is one clear goal, one agentic run and a review. Middle shapes a repeatable capability, and Lasting shapes every session in the repo.

Claude Cowork learners begin by writing a self-contained prompt and checking the result. They go on to shape a repeatable fetch-or-produce pattern, and finally work that runs without them.

All of these are ways to practice Description, the shaping of what Claude gives you. The AI Fluency Index found that Description skills appear to grow organically and non-linearly with exposure: longer-term users provide examples more often, set interaction style more deliberately and communicate tone expectations more clearly. When time is short, simply exposing people to several types of Description that they can practice should prove fruitful.